**Does the Leadfeeder plugin's company brief recommend a next step, or am I misremembering?**

You remember correctly. The `visitor-company-brief` skill, called Visitor Company Brief in the Leadfeeder plugin for Claude, includes a recommended next move. It produces a deep, structured brief on a single named company from Leadfeeder, and the brief has five elements: firmographics (descriptive facts about the company), engagement history, contacts on file, recent intent signals, and the recommended next move. Its scope is one company that visited your site. For a ranked view across the day's visiting companies, the plugin has a separate skill, `daily-visitor-brief`.